**Plugin upload returned 400 with no error code**

*New to the Plugins API. My upload was refused with a 400, and there's no `error_code` to look up. Did it leave a half-created plugin behind? If I fix what the message says, am I done?*

Nothing is left behind. When the Claude Enterprise Plugins API refuses a create-plugin or create-version upload for breaking an upload requirement, it responds `400` and stores neither a plugin nor a version, unless the particular rule says otherwise. The missing `error_code` is normal for this kind of `400`, so read `message` to learn what is wrong.

Fixing that issue may not be the end, as `message` might leave some problems unlisted. The server also runs checks beyond the published upload rules, so even an upload that satisfies all of them can be refused.